**URL and headers for sending events to a Managed Agents session on Amazon Bedrock?**

POST to `https://bedrock.$AWS_REGION.amazonaws.com/anthropic/v1/sessions/$SESSION_ID/events`, filling in your AWS region and the ID of the session. The documented curl example for this beta endpoint sets `Content-Type: application/json`, `anthropic-version: 2026-10-21` and `anthropic-beta: managed-agents-2026-04-01`, then signs the request with AWS credentials:

```bash
curl https://bedrock.$AWS_REGION.amazonaws.com/anthropic/v1/sessions/$SESSION_ID/events \
    -H 'Content-Type: application/json' \
    -H 'anthropic-version: 2026-10-21' \
    -H 'anthropic-beta: managed-agents-2026-04-01' \
    --aws-sigv4 "aws:amz:$AWS_REGION:bedrock" \
    --user "$AWS_ACCESS_KEY_ID:$AWS_SECRET_ACCESS_KEY" \
    -H "x-amz-security-token: $AWS_SESSION_TOKEN" \
    -d '{"events": [{"type": "user.message", "content": [{"type": "text", "text": "Summarize claim 2291."}]}]}'
```

Note the `/anthropic` prefix in the path, ahead of `/v1/sessions`, and that the two header values carry different dates.